**"Find User and Start DM": a user-lookup chain in the Zoom plugin**

"Find User and Start DM" is a skill-chaining example in the Zoom plugin's Team Chat bot use case, published in Anthropic's knowledge-work-plugins repository. It begins with the query `/bot who is John Doe?`, which the `zoom-team-chat` skill receives. The LLM identifies a "find_user" intent, and the `zoom-rest-api` skill searches users. The chain ends with `zoom-team-chat` showing the user info together with a "Send DM" button.